The Todoist plugin, according to its Claude marketplace listing, lets Claude assist a user with productivity and time blocking. The listing names three ways in which Claude does this: it searches the user's current tasks, it completes them, and it handles general management of tasks in Todoist. The tool list on the same page includes `find-tasks` and `complete-tasks`, whose names match the first two of those activities.